A consultant installs the same research chat app for two clients. At one, replies appear bit by bit; at the other, each message arrives complete. Does the second client need separate code?

It does not. The Chat SDK × Claude Managed Agents quickstart in anthropics/claude-quickstarts follows the rule "No previews must mean no change." Previews are the text fragments requested with the `event_deltas` param on the Managed Agents event stream. They are absent in two cases: when an organization lacks session streaming, and when the installed `@anthropic-ai/sdk` version lacks `event_deltas`.

In either case the same event loop sees only buffered events, meaning complete `agent.message` events, and posts each one whole. That is the entire pre-streaming behavior, which the quickstart preserves as a degraded path rather than as a second code path.